`page` is the optional query parameter that paginates the List Project Tag Values endpoint of the Claude Admin API. It takes the cursor from the previous response's `next_page` field, as a string with a maximum length of 48000. The cursor must be sent with the same `include_archived` (whether archived values are included) and `prefix` (the starting-text filter) as the request that produced it. Otherwise the request returns `400`. The Admin API for project tags is in beta for eligible Claude Enterprise organizations.